**The Cloud tab's errors behind a TLS-inspecting proxy**

The **Cloud** tab of the Claude Code VS Code extension can fail on a network whose proxy inspects TLS traffic, until Claude Code trusts the proxy's certificate. It can then show any of these messages:

* `Couldn’t load cloud sessions`
* `Cloud sessions could not be loaded`
* `Cloud sessions could not be read right now`
* `Your organization's policy could not be checked`

Earlier versions show `Remote server is not connected`.